**From a ranked list of causes to a first action**

A ranking of possible causes does not by itself tell a plant what to do next. What makes it a plan for the next morning is identifying one test, out of those for every candidate, that resolves the most at the lowest effort, and saying which candidates it tells apart. Anthropic's Claude for Manufacturing plugin makes this mandatory in its root-cause-capa skill: following the ranking there must be one line that begins "Cheapest discriminating test:".